**The `self_hosted` environment type**

In Claude Managed Agents (beta), a `self_hosted` environment behaves as a work queue. An environment worker, a process that you run on your own infrastructure, serves the queue. When you create a session targeting the environment, Anthropic enqueues that session as a work item. The worker claims the item, then downloads the agent's skills and the session's memory stores. As Claude requests tool calls, the worker executes each one locally and posts the result back.